Months ago, the developer of a wedding-planning agent handled `pause_turn` by following the steps published for the Claude feature that caused the pause. The team has now enabled Resumable Messages, and a reviewer asks whether to run the old steps, the new ones, or both.

Only the new ones apply. Resumable Messages is the Claude Platform beta (header `resumption-2026-10-08`) for continuing a stopped turn with a resumption token. On a request that enables it, its rules replace the steps that other features' documentation gives for the same stop.

The agent's handler should therefore depend on whether the request enabled Resumable Messages. If it did, a `pause_turn`, `max_tokens` or `server_timeout` stop follows the Resumable Messages rules, including the tokenless case, where `stop_details` has a `resumption` field of type `unavailable`.